A strategist on a multi-asset desk writes a market note before the open and maintains valuation models that go stale whenever rates move. She wants Claude to work from current market inputs, and her firm already takes data from LSEG.

The partner-built LSEG plugin gives financial professionals direct access to LSEG's market data and analytics from within Claude. Anthropic's announcement of Cowork finance plugins lists four uses: building DCF (discounted cash flow) models with live yield curves, drafting morning notes with real-time news, rebalancing portfolios with current cross-asset pricing, and analyzing deals with actual financing economics. The first two describe her mornings. One condition applies: the plugin is available for users with active LSEG data entitlements, so she should confirm that hers are active. It is found in Anthropic's public finance plugin repository.